**Q: Say I ask the Box Agent for a slide on a company's finances and then want it as a spreadsheet. I'm guessing it reuses the earlier work?**

It does. In the financial summary flow that Anthropic's Box case study describes, a user asks for a slide summarizing a company's financial position. The Box Agent, Box's AI agent, searches the user's Box folders, finds the previous quarterly report and recent monthly updates, and pulls the relevant figures. It returns a formatted draft slide with the initial work done, ready for the team to add insights. A follow-up request for the same output as a spreadsheet reuses what the agent already found.